Executive data is not returned by any S&P Global tool, and the tear-sheet skill in the S&P Global plugin (anthropics/financial-services) warns that management names taken from a model's training data will be stale. A profile of a potential acquisition target made with this skill therefore leaves out a table of executives. The instruction that Claude not include a Management Team table appears in the Corporate Development (Corp Dev) tear sheet template, which cites Data Integrity Rule 10 for the lack of executive data.